Terminal output reading "✓ Successfully published", followed by a line such as "✓ Server io.github.my-username/weather version 1.0.1", tells a developer that a Model Context Protocol (MCP) server's metadata has been accepted by the MCP Registry, a service still in preview. The second line reports which server name and version were published. An earlier line names the destination, `https://registry.modelcontextprotocol.io`. The command that prints these messages is:

```bash
mcp-publisher publish
```